One credential inside a Claude Tag bundle is addressed by two IDs, in the path /v1/organizations/claude_tag/bundles/{bundle_id}/credentials/{credential_id}. A GET or a POST on that path yields a `BetaClaudeTagBundleCredential` in the Anthropic Python SDK, while a DELETE yields a `BetaClaudeTagDeletedBundleCredential`. On the beta resource `client.beta.organization.claude_tag.bundles.credentials`, GET corresponds to `retrieve`, POST to `update` and DELETE to `delete`. Each of them takes `credential_id` first and `bundle_id` by keyword, and `update` also accepts `**params`.

```python
# client is an SDK client
deleted = client.beta.organization.claude_tag.bundles.credentials.delete(
    credential_id, bundle_id=bundle_id
)  # BetaClaudeTagDeletedBundleCredential
```